A startup's sole lawyer learns that the company is expanding into a new country. She uses several plugins from Anthropic's claude-for-legal repository and wonders whether each one needs to be told separately.

One edit is enough. Company name, industry, jurisdictions, practice setting and stage live in a shared file:

```
~/.claude/plugins/config/claude-for-legal/company-profile.md
```

When she runs `/legal-builder-hub:customize` and changes her jurisdictions, the Legal Builder Hub's `customize` skill tells Claude to write the change to that shared file and to add a note: "This change affects all 12 plugins — any plugin that reads your jurisdiction footprint now sees [new value]."

The note matters because the reach is wider than the hub. A change made here to any of those five fields flows through `company-profile.md` to the other plugins as well.